The clinical-trial-protocol skill, found in Anthropic's anthropics/healthcare repository, relates FDA device classes to risk status in its Section 10.6 guidance. Class III devices are usually Significant Risk (SR) and require PMA (premarket approval). Class II devices can be SR or Non-Significant Risk (NSR). Class I devices are usually exempt unless they are SR. When a device is on the 510(k) pathway, the protocol leverages safety data from the predicate device and justifies that the new device has a similar profile.